Diego manages product at a ticketing startup. He can find his way around Claude Code, but he has never memorised hosting commands, and the engineer who normally handles Railway is on holiday. He has the Railway plugin installed and isn't sure what to type.

The Railway plugin is used by asking Claude, in natural language, to manage Railway infrastructure. Its marketplace listing gives example prompts, among them:

- "Deploy my app to Railway"
- "Create a new Postgres database for my project"
- "Check why my deployment is failing"
- "Show CPU and memory metrics for my service"
- "Create an S3 bucket in the Amsterdam region"

Each is an ordinary sentence stating a goal. If this morning's release didn't go out, Diego can begin with the third prompt as written.